To show Claude's replies without markdown, or to alter the text that users of an Agent SDK application see, Claude Code offers a display-only hook. What it substitutes never reaches the transcript or Claude, since both retain the message as it was written, and verbose mode reveals the unmodified version. Only the rendering on screen differs. This hook is registered on the `MessageDisplay` event, which runs while an assistant message streams.